Bird-watchers email their sightings to a nature club in loose prose, and a PHP script asks Claude to pull out species, count and place. At present the script picks the reply apart with regular expressions, which fail whenever the wording shifts.

Structured output, a reply that follows a defined shape, fits this job. Anthropic's PHP SDK supports it with helper classes called `StructuredOutputModel` classes, which the club's script can use on `Anthropic\Client`, the client for the Claude API.

The club is also weighing a move to Amazon Bedrock, and that affects the design. Through at least SDK 1.22.0, the Bedrock client `MantleClient` does not take `StructuredOutputModel` classes, and neither does `Foundry\Client` for Microsoft Foundry. A request sent through either of those two clients has to describe species, count and place with a raw schema in place of the helper class.